Suppose a cheaper Claude configuration beats the required eval score, but by a margin smaller than the eval's normal run-to-run swing. Accepting it immediately is risky, because its cost would become the bar used to discard other candidates, possibly including the true winner. A measured frontier-hard case shows the hazard, with a one-point pass followed later by 6 of 20 on identical settings. The model × effort walk handles this through its promotion rule, which repeats the run before the cell is made incumbent.